Priya is drafting the permission list for a tool that keeps sales teams organized, and she is hunting for a version of the team permissions without a suffix, like the ones she found for deals. In the granular-scopes reference of the Zoom plugin, kept in Anthropic's knowledge-work-plugins repository, no such version appears. Each Zoom Revenue Accelerator Teams endpoint lists a single OAuth scope, and every one ends in `:admin`. There is no plain user-level form and no `:master` form for any of them. Get Team Detail is `zra:read:team:admin`, Create Team is `zra:write:team:admin`, and List Team Members is `zra:read:team_members:admin`. Deals differ, listing pairs such as `zra:read:deal` and `zra:read:deal:admin`. For anything involving Revenue Accelerator teams, her list uses the `:admin` scopes.